Before voting on a staff proposal to adopt an AI tool, the board chair of a neighborhood arts center asks a direct question: what keeps the community's trust intact once the tool is in use?

Anthropic's Claude for Nonprofits page answers under the heading "Safe for the people you serve." It names four things meant to keep the trust a community places in a nonprofit: advanced permissions, no training on data by default, security compliance, and decisions that stay with the nonprofit's team. The second item carries a condition the chair should repeat accurately to the board. Anthropic says the organization's data isn't used to train its models by default. The fourth item bears on the board's own role, since Anthropic says decisions remain with the organization's people.